**What does a Safety Case look like in the API?**

*New to this! I'm designing a table for cases from Anthropic's Safety Cases API. Which fields should I expect?*

Here is an open Safety Case from the beta Safety Cases API, part of the Compliance API:

```json
{
  "type": "compliance_review_case",
  "id": "rvc_01Hq3Zt8KpWv5NcR2yLbXs7D",
  "organization_id": "abcdef01-2345-6789-abcd-ef0123456789",
  "status": { "type": "open" },
  "created_at": "2026-11-23T18:42:07.106255Z",
  "updated_at": "2026-11-23T18:42:07.106255Z",
  "workspace_id": "wrkspc_01AbCdEfGhJkLmNpQrStUvWx",
  "policy_categories": ["cyber"],
  "enforcement_action": null,
  "transcripts": [
    {
      "item_id": "msg_01XFDUDYJgAACzvnptvVoYEL",
      "user_profile_id": null
    }
  ]
}
```

`type` identifies the object as `compliance_review_case`. Note that `status` is an object rather than a string, `policy_categories` is a list, and `enforcement_action` can be `null`. Each entry in `transcripts` stands for a flagged message and carries an `item_id` and a `user_profile_id`.